# Review: a host prepared for Claude Desktop SSH sessions on Amazon Bedrock

An administrator submitted this Linux host setup so that the Claude Code engine in Claude Desktop SSH remote sessions (7.37095.0 or later) can sign in to Amazon Bedrock with a profile on the host.

| Item | Submitted setup |
|---|---|
| Profile for most users | In `~/.aws/config`, names no credentials; the host has an instance role |
| Profile for one user | Names a `credential_process` program kept in the project folder |
| `~/.aws/config` | A link to a file in the team's repository |
| File access | Readable by the whole team |
| Security software | Keeps Claude Code out of `~/.aws` |

**Credentials.** The engine signs in through the named profile alone, and an instance role isn't enough by itself. The profile, whether in `config`, `credentials`, or both, must name its own source of credentials. Prefer ones that expire.

**The program.** Claude Code runs a `credential_process` program outside the sandbox. Move it, ideally to a place the user can't write to. At the least, no other user may be able to change it, and it must sit outside the folder the session opened in, all folders in `allowedWorkspaceFolders`, and anywhere else the sandbox allows writes.

**The link and access.** These files decide which AWS account gets the engine's requests and which program runs unsandboxed. Replace the link with a regular file, keep the folder directly under the home directory and free of project files, and let only the user who signs in read or write the files and folder. Use `allowedWorkspaceFolders` to stop sessions from starting in the home directory.

**Security software.** Claude Code runs as the user and must read these files. Ask the security team for an exception or another folder.